Ruth picks the answer she learned while clerking at a California firm and is marked wrong. She wants an explanation that shows both versions of the law.

When the majority or Uniform Bar Exam (UBE) rule and the student's state rule give different answers, the `bar-prep-questions` skill in the Law Student plugin of Anthropic's claude-for-legal repository tells Claude to say so explicitly in a set format. It opens this way:

```markdown
**Correct: C**

**Why C (UBE/majority rule):** [rule + application]

**Your jurisdiction (CA) diverges:** Under [California Evidence Code § X / CRPC Rule Y / CA Penal Code § Z], the rule is [jurisdiction-specific rule]. Under that rule, the answer would be [A/B/C/D].
```

Two parts follow. An "On the bar exam" note says which rule is the default on which portion of the exam, and "Rule to remember" gives a one-line takeaway flagging the split.